MCP integrations are how Bristol Myers Squibb (BMS) connects its internal data sources to Claude. Anthropic's customer case study on the pharmaceutical company reported that dozens of internal data sources had been connected this way. Thousands more were under consideration at the time of the case study, meaning they had not yet been connected.